`max_tokens` is the stop to use when replies from the Claude API run long. The API enforces it on one response, and the model can't see it. The signal for the same unit is the task budget, a token allowance counted across the whole agent loop, which the model can see and pace itself to but which nothing enforces. With thinking on, `max_tokens` covers thinking and tool calls as well as text, so a low value can end a request before any answer is written.